**Isn't `message_start` the authoritative place to get the model name in a stream?**

*Our UI badge shows the requested model on answers that clearly fell back.*

Not when server-side fallback is in play. With this Claude API beta (`server-side-fallback-2026-07-01`), a refusal can trigger a switch to another model partway through a streamed response. By then `message_start` has already gone out carrying the name of the model you requested, so your badge is showing a name that predates the switch.

Take the model from `to.model` on the `fallback` block. If the stream contains several `fallback` blocks, use the last one. In practice, set the badge from `message_start`, then overwrite it with `to.model` each time a `fallback` block arrives.